Tool definitions that rarely change and context that is refreshed daily need not share one cache point in a Claude API request; each section can have its own. Extra cache points also give finer control over what is stored, and they preserve hits when a conversation advances 20 or more blocks beyond its latest cache write. The limit is four per request, each one a `cache_control` breakpoint in prompt caching.